**Q: If my old Remote Control session really no longer exists on the server, I'd expect `claude --resume` to print "Couldn't reconnect to your Remote Control session". Is that the message to watch for?**

No, that message covers the uncertain case, where Claude Code can't confirm whether the remote session still exists. Remote Control sessions connect claude.ai/code or the Claude mobile app to Claude Code on your machine, and resuming with `claude --resume` or `claude --continue` tries to reconnect to the one recorded in the conversation.

When the server reports that the previous session is gone, "Couldn't reconnect to your Remote Control session" doesn't appear. Claude Code either starts a new session in its place or shows this:

```text
Previous session is unavailable — run /remote-control to start a new one
```